Update a Telemetry Destination, the Claude API endpoint `POST /v1/organizations/telemetry_destinations/{destination_id}`, accepts six body fields: `display_name`, `endpoint_url`, `headers`, `state`, `traces` and `workspaces`. A request has to include at least one of them. Fields left out of the body keep their stored values. The one exception is the destination's registered headers, which are removed if the request changes the hostname or port of the endpoint. This body changes only the name:

```json
{"display_name": "Production traces"}
```